**Reading a restaurant name and a total from two receipt images**

"The name of the restaurant is The Breakfast Club and the total amount on the receipt is $78.86." Claude produced that reply from one message holding two image blocks, each a piece of the same receipt, followed by the text "Output the name of the restaurant and the total." One Messages API request was enough to obtain both values. The exchange is the multiple-image example in the Claude Cookbook notebook on vision best practices, dated May 8, 2024, where the model constant is `claude-opus-5-5`.